**Q: What research shapes Juno's prompts, and what happens to users' mood?**

The prompts behind Juno, a Claude-based assistant for chronic illness, draw on two things. One is motivational theory, which Juno applies by guiding people toward their own realizations rather than naming what's wrong. The other is CEO Marshall Gould's Oxford research, showing that people with chronic illness engage roughly eight times more with encouragement and small wins than with negative content. Juno's own semantic analysis found that mood often dips over the first few sessions, when Juno isn't simply telling people what they want to hear, and then climbs over time.